Both an ID and a version number are attached to a newly defined agent in Claude Managed Agents (beta), readable in Python as `agent.id` and `agent.version`. The ID is the value that a session later uses to reference the agent. To get them, a developer supplies a name, a model (here `claude-opus-5-6`), a system prompt and a tool list to the Anthropic Python SDK method `client.beta.agents.create`.

```python
from anthropic import Anthropic

client = Anthropic()

agent = client.beta.agents.create(
    name="Research Helper",
    model="claude-opus-5-6",
    system="You research topics and save notes to files.",
    tools=[{"type": "agent_toolset_20260401"}],
)

print(agent.id, agent.version)
```